**Two headers shared across platforms when archiving a session**

The URL and authentication differ between the Claude API, Claude Platform on AWS and Google Cloud (Anthropic managed), yet the example requests that archive a Managed Agents session have two headers in common on all three. One gives the API version, `anthropic-version: 2026-10-21`. The other names the beta, `anthropic-beta: managed-agents-2026-04-01`. A curl call to the beta Archive Session endpoint that follows these examples keeps both lines unchanged when moved from one of these platforms to another.